**Decision guide: should a Claude Managed Agents session use async tools?**

Async tools are a beta feature of Claude Managed Agents. With them, the agent can keep working and answer messages while tool calls run. Without them, each call blocks the agent until the result comes back. Four questions settle whether the feature fits.

**Who runs the tool loop?** If you run your own tool loop, the feature to look at is async tools on the Messages API. The Managed Agents version is turned on for a Managed Agents session.

**How long do the tool calls take?** When every call is short, leave async tools off, because a session without them is simpler. The feature pays off with slow calls. A deploy that takes several minutes is the typical case: by default the agent can do nothing else during it, while with async tools it can write the release note in the meantime.

**Does a tool take a risky step?** Deploys and payments are examples of risky steps. For such tools, and for any design that relies on approvals, using async tools safely matters most, and Anthropic's guidance titled "Use async tools safely" is meant to be read before you build.

**How is the data handled?** Async tools in Managed Agents are not eligible for zero data retention (ZDR). The one exception is self-hosted Managed Agents under Legacy ZDR. A session is a stateful resource, so its transcript remains until you delete it.